A developer who wants to use the Zoom Meeting SDK from a React Native project begins by adding Zoom's wrapper package through npm. That is the first instruction in the React Native setup guide shipped with the Meeting SDK skill of the partner-built Zoom plugin, a Claude plugin kept in anthropics/knowledge-work-plugins on GitHub. The command it gives is:

```bash
npm install @zoom/meetingsdk-react-native
```

The package being installed is named `@zoom/meetingsdk-react-native`.